User impact is best measured at the outermost layer of a system, because client retries multiply a single failed action into several failed calls deeper inside; those inner counts are still a true picture of load on the dependency. Demand can also be undercounted. After a rate limiter, load shedder or circuit breaker trips, what passes through reflects admitted traffic only, and real demand has to be read from client-side attempts or the counter of rejected or dropped requests. Both distortions are covered by the checklist of the `incident-investigate` skill in Anthropic's claude-tag-oncall plugin.